After finishing a cease-and-desist letter to a rival brand, a trademark attorney at an apparel company agrees that the dispute should be tracked. He has already entered the other side's name, the jurisdiction and his working theory once, and he does not want to type them again.

The litigation-legal plugin in Anthropic's claude-for-legal repository carries those details forward. When a user accepts the matter-creation offer at the end of `/demand-draft`, the skill tells Claude to trigger `matter-intake`, the plugin's intake for new matters, with fields pre-populated from the demand intake:

- counterparty
- type
- jurisdiction
- `source: demand-letter`
- initial theory
- internal stakeholders

The pre-filled values are not treated as settled. The user reviews the fields and confirms them, so the attorney reads over what was copied and checks it against what he knows.